**Q: Pyvar Arch Compute bundles a whole set of skills, right?**

No, the listing for the Pyvar Arch Compute plugin in the Claude marketplace shows just one included item, a skill named `pyvar-arch-compute`. That skill supplies architecture notes, meaning a description of how the software is built, and its stated audience is contributors to the pyvar codebase. The listing gives the location of that codebase as github.com/fibtecltd/pyvar. A developer who contributes code to that GitHub repository is the reader that the `pyvar-arch-compute` notes are written for.